A dead-code cleanup tool deletes any finding whose checker disagreed, then shows Claude only the survivors. The lead agent never learns what was disputed or why.

Anthropic's orchestration mode example for the Claude API (Python SDK, `claude-opus-5-6`) keeps everything. Its `run_workflow` function runs subtasks as parallel subagents, has a verifier try to refute each result, and joins the pairs into one string with this layout:

```text
[agent 1: <task>]
<result>

[verify 1]
<verdict>
```

Further pairs follow as `[agent 2: ...]` with `[verify 2]`, and so on. No code drops a result whose verdict reads `refuted: <why>`. The string goes back as the Workflow tool's result, so the orchestrating model can weigh a finding alongside its verdict. Verifiers are instructed to default to refuted when uncertain, so that label can reflect doubt as well as contrary evidence.